JWT-SVIDs from Idira Secure Workload Access are live credentials: a workload exchanges one for an Anthropic access token through Workload Identity Federation. Never paste one into a web-based JWT decoder. Read its `iss`, `sub`, `aud` and lifetime by decoding it in the place where the workload runs. On Kubernetes, that means `kubectl exec` in the application container; on VMs and bare-metal hosts, run the decoding command as the workload's user.